Claude Managed Agents (beta) is not eligible for Zero Data Retention (ZDR). One exception exists: self-hosted Managed Agents under Legacy ZDR. Sessions, the agent instances that run within an environment and hold conversation history, are stateful resources. The transcript of a session persists until the developer deletes it.